Claude in Microsoft 365, the add-in for Word, Excel, PowerPoint and Outlook, can convert an Excel analysis into a PowerPoint deck in a chosen template. An example request is "Take the analysis I just did in Excel and turn it into a three-slide deck for the QBR, using our deck template." The deck builds in the slide master with native, editable charts carrying the updated numbers from Excel.